**Q: Our Claude agent has a planning mode and an editing mode, and we swap the `tools` array between them. Cache hits vanish at each switch. How do people handle modes?**

Keep one fixed tool set. The Claude API renders `tools` first, at position 0, ahead of `system` and `messages`. Since prompt caching matches on the prefix, adding, dropping or reordering a single tool mid-conversation invalidates the whole cache.

There are two ways to express modes without touching the list: give Claude a tool that records the mode transition, or state the current mode in message content. Serialize the tools deterministically as well, sorted by name, so their order can't drift between requests.